Charm Industrial, a carbon removal company, handles a large volume of data for each ton of carbon it removes. Anthropic's case study puts it at tens of thousands of data points across dozens of different systems and hundreds of components per ton. Kevin Niparko, Head of Product at Charm Industrial, described the range: "We collect everything from meter readings on our pyrolyzers to truck scale tickets, all of which must be meticulously tracked and verified for carbon credit certification." Pyrolyzers are the machines Charm uses to turn biomass into bio-oil.